**Code review: caching setup in a Go service that calls Claude Opus 5.6**

The change under review sends requests to `claude-opus-5-6` on the Claude API with the Anthropic Go SDK. Its description says that the tool definitions and both system blocks should stay cached for an hour, and that cache diagnostics (the `Diagnostics` request field) are on from the first turn. The submitted first-turn fields were:

```go
System: []anthropic.TextBlockParam{
    {Text: rules, CacheControl: anthropic.NewCacheControlEphemeralParam()},
    {Text: reference},
},
Diagnostics: anthropic.DiagnosticsParam{},
```

**Comment 1: marker position.** `System` is a slice of `anthropic.TextBlockParam`, and the way to cache tools plus system prompt as one unit is to set `CacheControl` on the final block. Please move it from `rules` to `reference`.

**Comment 2: lifetime.** `NewCacheControlEphemeralParam()` gives the 5-minute default. The one-hour time to live needs the struct form with `TTL: anthropic.CacheControlEphemeralTTLTTL1h`.

**Comment 3: diagnostics.** A zero-value `DiagnosticsParam{}` transmits nothing. The first turn has to set `PreviousMessageID` to an explicit null using `param.Null[string]()`, from `github.com/anthropics/anthropic-sdk-go/v2/packages/param`.

Suggested replacement:

```go
System: []anthropic.TextBlockParam{
    {Text: rules},
    {
        Text:         reference,
        CacheControl: anthropic.CacheControlEphemeralParam{TTL: anthropic.CacheControlEphemeralTTLTTL1h},
    },
},
Diagnostics: anthropic.DiagnosticsParam{PreviousMessageID: param.Null[string]()},
```

**Comment 4: evidence.** Before merging, please attach the values of `resp.Usage.CacheCreationInputTokens` and `resp.Usage.CacheReadInputTokens` from a couple of consecutive requests, since those are the response fields used to verify hits.